**How can I tell that a turn was triggered by a background task notification? Should I search the text for the automated-event notice? TypeScript Agent SDK.**

Matching text isn't necessary, because the TypeScript Agent SDK exposes a structured field. On the `SDKResultMessage`, test whether `origin.kind` equals `"task-notification"`. If it does, the turn is a task-notification turn, and `origin.subkind` shows what raised the notification.

```typescript
function inspect(result: SDKResultMessage) {
  if (result.origin?.kind === "task-notification") {
    console.log("raised by:", result.origin.subkind);
  }
}
```

Mind the spelling: the `origin.kind` value uses a hyphen, while the `subtype` of `SDKTaskNotificationMessage` is `"task_notification"` with an underscore. One subkind you can meet is `scheduled-trigger`.